**Q: I put a few folders under `allowRead` in my `~/.claude/settings.json`, but Claude Code's `/status` says `sandbox.filesystem.allowRead is ignored`. Did I write the entries wrong?**

The warning points at a lock set above you. Your managed settings have `allowManagedReadPathsOnly` turned on, and while that lock is in place Claude Code's sandbox honors only the `allowRead` paths that come from managed settings. The entries in the file that the warning names are skipped. Both `/status` and `claude doctor` report it, with the entry count and the path:

```text
sandbox.filesystem.allowRead is ignored — managed settings set allowManagedReadPathsOnly, so only allowRead paths from managed settings are honored. The 3 entries in /home/you/.claude/settings.json will NOT apply (see https://code.claude.com/docs/en/settings#sandbox-settings).
```